A developer building a recipe-sharing app sees sign-ups arriving from Greece, Thailand and Turkey. She assumes that she needs a translation service in front of Claude and another behind it, so that the model only ever sees English.

Multilingual support on Claude Platform means Claude can take those messages directly. It is a stable capability available on every model, and it is always on in the Messages API and in Managed Agents. Claude reads input and writes output in most world languages that use standard Unicode characters, and its zero-shot performance, meaning performance on tasks given without worked examples, is particularly strong across languages.

She can send the users' text as written and state the desired reply language in the system prompt. Because performance varies by language, she should test each language that her app serves.